If a user re-authorizes a Zoom app, or removes it, that user's existing tokens become invalid. The partner-built Zoom plugin's OAuth token lifecycle guide advises apps to watch for two errors, 401 Unauthorized and 4741 "Token has been revoked", and to respond by asking the user to re-authorize. From the developer's side, the guide describes the situation under the symptom "All tokens revoked unexpectedly".